**Q: My understanding is that QuickDesign's Spy Brands doesn't cover every brand, so an empty search just means it hasn't been indexed. Correct?**

Yes, provided spelling problems have been ruled out. Spy Brands, the competitor ad library in the QuickDesign CLI, is curated and makes no attempt to be exhaustive. A search for a brand that isn't indexed yet returns an empty array:

```bash
quickdesign spy brands --search "<X>"
```

The output in that case is `[]`. Before v0.6.0 of the CLI, that result was a dead end. There is now an add path through `quickdesign spy add`, which registers the missing brand from its Facebook page. The QuickDesign skill in the claude-plugins-community repository warns that this path should be used carefully, since it has no rate limit and a wrongly added brand needs manual cleanup until `spy remove` ships.